**Our key has `read:org_audit` only. Must we request another?**

*An existing Compliance Access Key of ours carries `read:org_audit`. Before I ask for a new one with a compliance scope: is that necessary for Security posture activities?*

The scope you have is sufficient. Security posture activities in the Compliance API's Activity Feed can be read with a Compliance Access Key that holds either `read:compliance_activities` or `read:org_audit`, and one of the two is enough.

Check two other conditions before you start. The Compliance API has to be enabled, and the key has to cover the organization whose Security posture activities you want. If both hold, your current key can read the `org_security_control_attestation_updated` activities that record changes to attestations.